The Docker Compose host for a Claude Enterprise MCP tunnel stack is a Linux machine or VM. The deployment needs Docker Compose 2.24 or later, cosign 3 or later, OpenSSL 3, and a user with access to Docker and `sudo`. Its firewall has to allow DNS and outbound connections on TCP 443 to the required hostnames. The engineer runs the setup commands in bash or zsh. On Kubernetes, the tunnel is set up with Helm instead.